Without a dedicated stream for each request, an MCP client cannot signal cancellation by closing one, so it needs an explicit message. That is the situation on the stdio transport. The Model Context Protocol (MCP) 2026-07-28 specification therefore makes the message mandatory (MUST) there: the cancelling client sends `notifications/cancelled` with the ID of the request in `requestId`. Streamable HTTP differs, because closing the SSE response stream already counts as cancellation on that transport.